# Design note: a "member experience" panel built on effective settings

This internal panel tells help desk staff what members of an organization can expect in the Claude apps. Its data comes from the Claude Compliance API endpoint `GET /v1/compliance/organizations/{organization_id}/settings`, and each row maps to one Boolean setting.

**Mobile needs two rows.** The single admin control "Mobile app restriction" surfaces as two values. `public_mobile_apps_enabled` covers Claude's mobile apps, such as Claude for iOS and Claude for Android, and excludes Claude for Intune. `managed_mobile_apps_enabled` covers Claude for Intune. The second row is labeled "allowed" rather than "available", because true does not mean the app has been set up.

**Usage visibility.** `member_usage_dashboard_visible` ("Member analytics") shows whether members can view their own spend by product, model and skill. `member_usage_ring_enabled` ("Usage ring in the message box") shows whether a member nearing their own usage or spend limit sees a ring in the chat and Cowork message box indicating how much of the limit is used. The row carries a footnote that the setting doesn't apply to the mobile apps.

**Content and context.** `third_party_interactive_content_enabled` ("Interactive content") says whether Claude can display maps, images and other visual content from third-party services. `work_across_apps_enabled` ("Let Claude work across apps") says whether Claude can share context between apps such as Excel and PowerPoint. `voice_mode_enabled` says whether the organization's voice mode setting is on.

**Left off the panel.** `office_agents_otlp_export_configured` reports whether an OpenTelemetry endpoint is set for Office agents monitoring, which belongs on an operations view instead.

The panel header states that limits from a member's role are not reflected.